The fields of a `user.define_outcome` event in Claude Managed Agents are shown below as sent through the Python SDK's `client.beta.sessions.events.send`. `description` states the deliverable. `rubric` holds the grading criteria, here as `"type": "text"` with the criteria string in `content`. `max_iterations` is optional (default 3, maximum 20). This event replaces `user.message` as the kickoff.

```python
STARTER_RUBRIC = """# Report rubric - starter, tune the criteria
- Output is a single `report.md` in /mnt/session/outputs/
- Every claim cites a source URL
"""

client.beta.sessions.events.send(
    session_id=session.id,
    events=[
        {
            "type": "user.define_outcome",
            "description": "Write a competitor-pricing report as report.md",
            "rubric": {"type": "text", "content": STARTER_RUBRIC},
            "max_iterations": 5,
        }
    ],
)
```